**I'm baking a machine image for trying self-hosted Claude Managed Agents with Compose. Which packages go in, and can the first boot be offline?**

Install the latest Docker Engine together with the Compose plugin. That is the one you invoke as `docker compose`, with a space; the older `docker-compose` is not the one to use. On the same machine that runs Docker, add `openssl`, which generates the secrets in `.env`, and the `ant` CLI, which you use to create an agent and chat with it.

The first start can't be offline. The initial build pulls from three places: Docker Hub, the Alpine package repositories and GitHub releases. Make sure the machine can reach all three when you first run `docker compose up --build -d`.